**After the demo part of the Claude Agent SDK workshop, what do people do in the breakouts?**

They assemble an agent for a use case of their choice. The `02-breakouts/` folder in anthropics/agent-sdk-workshop supplies libraries of tools and sub-agents that have already been written for the Python Claude Agent SDK, and attendees combine those pieces into a working agent. Examples of breakouts include customer-support, account-intelligence and sre-agent.

Where the guided demo teaches the SDK primitives, the breakouts teach two other skills: composition, meaning deciding which pre-built parts go together, and prompt engineering. Attendees choose from lists and write prompts, and they don't write code.